**`skills/.trash/` and `plugins/.trash/` in Claude Code**

`~/.claude/skills/.trash/` and `~/.claude/plugins/.trash/` hold skills and plugins that the claude.ai sync removed, for instance after you turn one off on claude.ai or stop syncing. You can recover them from these folders. Claude Code deletes them once they are older than the `cleanupPeriodDays` retention setting. A folder can go sooner in two cases: it is over 7 days old and has three newer copies, or `.trash/` contains more than 1,024 folders.